Rosa manages a small architecture studio and spends half her week on client calls. She also drafts proposals with Claude, and she wishes it could draw on what her clients said in those calls.

While browsing the Claude marketplace on claude.com, she finds a plugin called Fathom, listed under the title "Fathom – Your Meeting Intelligence Layer". Its tagline reads: "Your meeting notes, transcripts, and context – now part of every Claude conversation". That matches her problem, because the listing presents meeting material as something available inside her chats with Claude. To set it up, she uses the listing's "Add to Claude" link, which opens in a new tab.